A maintainer of an open-source Python library wants Claude to run builds and tests freely, but he wants to look at every push to the remote before it happens. His workaround has been to keep all prompts on, which means clicking through dozens of harmless commands.

Claude Code lets him combine two things. Bash sandboxing has the operating system restrict where shell commands write and which hosts they reach, and its auto-allow option approves most sandboxed Bash commands with no prompt. Permission rules still count when auto-allow is on: Claude Code can ask about or block a sandboxed command that matches an ask rule or a Bash deny rule. He adds this ask rule to his permissions:

```
Bash(git push *)
```

Most sandboxed commands then pass without interruption, while a matching `git push` can still bring up a prompt. A Bash deny rule can block a command in the same way.